External Keys and Workspaces in the Anthropic TypeScript SDK both received a user profile ID field, `user_profile_id`, on 2026-11-02 in version 1.4.0. Before that, enforcement status, actions and a filter had come to user profiles in version 1.1.0 (2026-10-21). General availability of the User Profiles feature itself dates from 2026-10-20 and version 0.136.0.